**I asked Claude Opus 4.6 for a small change and got extra files, a new abstraction layer, and options I never requested. Is that typical, and can I rein it in?**

It's a known tendency. Claude Opus 4.5 and Claude Opus 4.6 both lean toward overengineering: they create extra files, add unnecessary abstractions, or build in flexibility that wasn't requested. The remedy is specific prompt guidance to keep solutions minimal. Anthropic's sample prompt for this opens with these lines:

```text
Avoid over-engineering. Only make changes that are directly requested or clearly
necessary. Keep solutions simple and focused:
```

The sample then lists concrete limits in four areas: scope, documentation, defensive coding, and abstractions. Add this kind of guidance when you see the behavior in your own runs.